**Two directions of progress in an async tool loop**

News about long-running work on the Claude API travels two ways: from the application to Claude, and from Claude to the user.

**Application to Claude.** This direction is fully under the application's control. It sends a late `tool_result` for the async call, reusing the `tool_use_id` and marking it as running:

```json
{
  "type": "tool_result",
  "tool_use_id": "toolu_01",
  "content": "Job 12: 120 of 228 tests done so far. FAILED test_login",
  "status": "running"
}
```

The price is one request and one response per update, which is why output gathered between requests belongs in one block.

**Claude to the user.** This direction is less certain. Suppose Claude summarizes one finished call and then invokes its `wait` tool for another. The summary precedes a tool call, and some models can return such text as a `thinking` block instead of a `text` block. At the default `thinking.display` on those models, that block is empty.

An application that has to display such reports gives Claude a tool for messaging the user. It is listed in `tools` from the first request, and the system prompt directs Claude to use it for these reports and to answer in ordinary text when no call is running. Prompting Claude Fable 5 contains a sample tool that isn't specific to that model, and the guides for Claude Opus 5.5 and Claude Sonnet 5.5 cover user-facing progress updates.

Answering wait calls with the recommended text improves delivery too, although less on Claude Fable 5 than on the other models. Neither measure is a guarantee, as Claude can still write text and then call `wait`.